Having updated a few member roles and reactivated his everyday profile, the developer of a knitting-pattern app considers the admin session over. Two leftovers remain from his `ant` CLI sign-in for the Claude Platform Admin API.

The first is on disk. Switching profiles leaves the admin profile's credential stored. If he won't need it for his next admin session, he logs that profile out by name, which revokes its tokens on the server and deletes the credential:

```bash
ant auth logout --profile admin
```

The second is in the terminal. The sign-in steps unset `ANTHROPIC_API_KEY` and exported `ANTHROPIC_AUTH_TOKEN`, in that one shell only. Closing the shell undoes both. To keep working in it, he unsets `ANTHROPIC_AUTH_TOKEN` and sets `ANTHROPIC_API_KEY` again if he uses it. Otherwise the SDK and CLI go on sending the exported token there, whichever profile is active.